**Turning on git and Command Prompt scripts in Claude Science on Windows**

When git or Command Prompt scripts won't run in cells, or PowerShell can't change folders, the Claude Science desktop app on Windows may be missing a one-time permission from Windows. Someone who answered **No** to the prompt can still grant it through **Settings** > **Permissions** by pressing **Ask Windows now**. Answering **Yes** at the prompt hands approval to Windows, and non-administrators need an administrator's password. Declining has no effect on Python and R cells. This applies to the closed desktop app, whose access ran until December 16, 2026 (Enterprise: January 8, 2027).